**Q: We haven't uploaded a floor plan or picked our OEE thresholds. I believe the Claude for Manufacturing morning report still works fine without those. Is that so?**

Yes. In Anthropic's Claude for Manufacturing plugin, the daily-production-report skill can draw each machine's figures on a schematic of the floor when a layout is on file. Without a floor layout, the skill has Claude print one line saying none is on file and how to set one up, and nothing else in the report changes.

OEE (overall equipment effectiveness) thresholds set the colours on that schematic. Until the plant confirms its own thresholds, the defaults are used and labelled as defaults.